**Q: My assumption is that a person checking each command catches more dangerous ones than Claude Code's auto mode does. Is that right?**

Anthropic's study found the opposite. In Claude Code's auto mode, a separate model checks higher-risk actions before they run. Anthropic studied 1,053 paid testers in a test environment, with dangerous commands injected. People caught 13.6% of those injected commands, while auto mode blocked 89% of the same commands. Two limits apply to that result. The numbers come from a test environment with paid testers, and Anthropic itself warns that auto mode reduces risk but doesn't eliminate it.